**Support thread: the first exchange works, the retry does not**

**Reported:** Our job on Google Cloud calls the Claude API through Workload Identity Federation. We fetch the Google-signed identity token from the metadata server once at startup, keep it in memory, and post it to `POST /v1/oauth/token` inside a retry loop. Later attempts fail after one has gone through.

**Reply:** Open the authentication history page in the Claude Console (`platform.claude.com/keys/workload-identity?tab=history`) and read the failure reason. If it says `jti_reused`, you presented a JWT that carries a `jti` claim and had already been exchanged. Such tokens are single-use by default, and a retry loop that resends a cached JWT is the usual cause. The same failure hits a restarted process that presents a token it exchanged earlier, and an SDK refresh that rereads a token file nobody rotated.

**Reported:** What should we change?

**Reply:** Because you fetch your own tokens, mint a fresh JWT for each exchange, retries included. The advice holds for any workload that fetches for itself, whether the JWT is the Actions OIDC token in a GitHub Actions CI workflow or comes from an Okta service application's client-credentials flow. Workloads that rely on `ANTHROPIC_IDENTITY_TOKEN_FILE` solve it differently: they rotate the file's token well within the minted Anthropic token's lifetime, so a new one is waiting before each refresh.

**Reported:** Could we turn the check off?

**Reply:** The setting is `check_jti`, and it belongs to the federation issuer, the registration of your identity provider. Disabling it takes replay protection away from every rule on that issuer, not only yours. Keep it as a last resort for a token source that cannot rotate often enough.